**I've written a lot of REST clients, so I was about to send a PATCH to update an existing workspace member in the Claude API. That's the verb for it, isn't it?**

No, the documented method for updating is `POST`. The Claude API's beta organization endpoints address an individual workspace member by workspace ID and user ID, with three operations on that path:

```
GET    /v1/organizations/workspaces/{workspace_id}/members/{user_id}
POST   /v1/organizations/workspaces/{workspace_id}/members/{user_id}
DELETE /v1/organizations/workspaces/{workspace_id}/members/{user_id}
```

`GET` is Get Workspace Member and retrieves the member, `POST` is Update Workspace Member, and `DELETE` is Delete Workspace Member. A `POST` to `/members` without the `{user_id}` is a different operation, Create Workspace Member.